**Hash, `MessageParam`, or `UserMessageParam`: which is valid in Ruby?**

*Our repo has all three styles after a half-finished upgrade, and I can't tell which ones are leftovers.*

None of them is a leftover. The Claude Ruby SDK v2 (API version `2026-10-21`) accepts all three:

```ruby
{role: :user, content: "Hello, Claude"}
Anthropic::MessageParam.new(role: :user, content: "Hello, Claude")
Anthropic::UserMessageParam.new(content: "Hello, Claude")
```

Messages written as hashes did not change. The second form still works, though what it returns is an instance of the class for the given role, here `Anthropic::UserMessageParam`, because `MessageParam` is now a union of the user, assistant, and system classes. The third form builds the role's class directly and needs no `role:`.